An IT manager finds an unfamiliar name among the members of a Claude Platform workspace. He wants to know whether additions like this are recorded, along with new keys and changed settings.

They are, in the Claude Platform Compliance API, under the category called "admin and system activities." Anthropic defines these as actions that modify access to or configuration of resources. Its examples are:

- adding a member to a workspace,
- creating an API key,
- updating account settings,
- modifying entity access.

Adding a member changes who has access, so it belongs in this category. To look for the event, an admin queries the API's activity feed endpoint with an admin API key and can filter by time range, specific users, or API keys. The addition appears only if it happened after the API was enabled.